**Memory tool storage and SDK support**

The Claude API memory tool, which lets Claude keep files that persist between sessions, runs client-side. Storage is therefore in the developer's hands and is whatever the developer's implementation provides. Four SDKs ship helper classes or functions for building that backend: Python, TypeScript, Java and C#. One gap needs attention before deployment: the reference implementations have no built-in access control, so a multi-user system must add authentication and per-user memory directories in its tool handlers.